**`metadata_only`: the Anthropic SDK's default content mode**

`metadata_only` is the content mode that the Anthropic SDK's OpenTelemetry tracing starts in. A span is the trace record that the SDK emits for a request or a tool use, and in this mode spans omit your prompts and Claude's responses. Switching the mode to `content` adds them. Set `traces.content_mode` in code, or set `ANTHROPIC_OPEN_TELEMETRY_TRACES_CONTENT_MODE=content` in the environment. The code form in Python looks like this:

```python
from anthropic import Anthropic

client = Anthropic(open_telemetry={"traces": {"content_mode": "content"}})
```